`/claim-chart`, in the litigation-legal plugin of Anthropic's claude-for-legal repository, tells Claude to ask first which of two kinds of chart the user wants. A patent claim chart maps claim limitations element by element, and serves patent contentions, IPR (inter partes review) petitions or responses, and FTO (freedom-to-operate) charts. A civil element chart maps the elements of a cause of action or affirmative defense against the evidence, and serves complaint plausibility checks, discovery planning, MSJ (motion for summary judgment) prep and order-of-proof outlines.